Surveillance systems at investment firms flag trades and messages that might break a rule. Anthropic's guide "The AI investment firm" notes that most of these flags turn out to be false alarms, and it presents the review of surveillance alerts as one of the main compliance use cases for Claude in the middle office.